**Q: My teammate says one MCP tool with an overlong name takes down every request in Claude Code. That's why we avoid long names. Still true?**

That was the behavior before v2.1.292. Those versions of Claude Code sent the tool even when its full name, such as `mcp__<server>__<tool>`, exceeded 128 characters, and the Claude API rejected every request that included it:

```text
API Error: 400 ... tools.N.custom.name: String should have at most 128 characters
```

From v2.1.292, Claude Code leaves such a tool out of the tools it sends to Claude, and the server's other tools keep working. The 128-character limit itself remains, so the long-named tool isn't sent until its full name is shortened.